`tool_result` is the content block type that returns a tool's output to Claude in the Messages API. It belongs inside the content array of a message whose role is `user`. Its `tool_use_id` matches the `id` of the `tool_use` block in which Claude called the tool, and its `content` holds the output. In raw JSON:

```json
{"role": "user", "content": [
  {"type": "tool_result", "tool_use_id": "toolu_abc123", "content": "72°F and sunny"}
]}
```